Aisha's import job reserves space for 50 rows per page of Claude cost data. It worked while she split spending by model, then broke when she also split it by kind of charge and more than 50 rows arrived.

The job calls the legacy `GET /v1/organizations/analytics/user_cost_report` endpoint (Claude Enterprise, `read:analytics` scope). Its `group_by[]` parameter breaks each user's row out by dimensions and accepts the same values as the bucketed `/cost_report` endpoint. The dimensions differ in how they treat `limit`. Rows created by `product`, `model`, `context_window`, `inference_geo` and `speed` count toward it. Rows created by `cost_type` and `token_type` do not.

```
GET /v1/organizations/analytics/user_cost_report?starting_at=2026-03-01T00:00:00Z&limit=50&group_by[]=model&group_by[]=cost_type
```

Whenever `cost_type` or `token_type` is requested, a page can exceed `limit`, so Aisha's code must accept a `data` array of more than 50 rows.